Hiro manages cloud infrastructure security for a company with dozens of internal and customer-facing applications. He wants to bring Claude into his team's security work, but he cannot tell whether to cover everything at once or pick a single target.

The Cyber 101 virtual workshop from Anthropic and its partner Tenex has a part called "Where to start" for this decision. It explains why a team should begin with one important app that it can fix fast. Both conditions count: the app has to be important, and the team has to be able to fix it quickly. The same part covers the questions that decide which finding goes first. Hiro's move is to look through his list for one application that meets both conditions and begin there.